**Q: Why do Claude Code plugin hook examples have those ugly escaped quotes around `${CLAUDE_PLUGIN_ROOT}`? Can I drop them?**

It depends on whether the hook passes `args`. A `command` with no `args` is run through a shell, so the path needs double quotes to remain a single shell word once `${CLAUDE_PLUGIN_ROOT}` expands. The backslashes are there because the quotes sit inside a JSON string:

```json
{
  "type": "command",
  "command": "\"${CLAUDE_PLUGIN_ROOT}/scripts/format.sh\""
}
```

Keep the quotes in this form. If you supply `args` instead, no shell is involved and every element is handed over as exactly one argument. Values in `args` therefore need no quoting.